**Our button-only meeting recap runs on Claude Platform with EFS. A colleague insists we vet every customer for eligibility first. Is she right?**

Not if the recap really is non-promptable, meaning your product reliably limits the instructions, the output, or both. In that kind of offering your product, and not the customer, determines what Claude can be used for. With Enterprise Frontier Safeguards (EFS) on Claude Platform, you can therefore serve all of the offering's end customers (your own customers).

One group is the exception: end customers who store their own safety data and review their own Safety Cases have to be eligible. This answer is specific to Claude Platform. For EFS on a cloud platform, including Claude Platform on AWS, check the requirements for each kind of offering.